# Worked example: finding the right plugin commands in a Claude Code session

Priya has started Claude Code by running `claude`, and she wants a plugin from the official marketplace. A marketplace is a catalog that Claude Code installs plugins from. Her guesses show how a session responds to spellings that aren't real commands.

**Attempt 1.** She types `/install <plugin>`, and Claude Code replies `Unknown command: /install`. That is the usual pattern for a nonexistent session command, `Unknown command: /<name>`. In a shell, the `claude` binary reports such mistakes differently, as `error: unknown command '<name>'` or `error: unknown option '<flag>'`.

**Attempt 2.** Deciding to add the marketplace first, she types `/plugin add <source>`. No error appears, but the `/plugin` panel simply opens on the **Discover** tab. The command that adds a marketplace is `/plugin marketplace add <source>`.

**Attempt 3.** She uses the right command but supplies `marketplace.anthropic.com` as the source. Claude Code rejects that value with either `Invalid marketplace source format` or `That isn't a marketplace source`. The official marketplace is added from `anthropics/claude-plugins-official`.

**What works.** At the Claude Code prompt, she enters these two commands in order:

```text
/plugin marketplace add anthropics/claude-plugins-official
/plugin install <plugin>@claude-plugins-official
```

Later she types `/plugins` by accident, with an extra letter, and the interactive panel opens anyway. Both `/plugins` and `/marketplace` are valid in a session and open the same panel as `/plugin`.